**Q: How can I test that a resumed review agent really looks at the current code and doesn't just repeat what it remembers?**

Change the repository in two ways between cycles, as the Claude Cookbook's scheduled repository reviewer recipe for the Python Claude Agent SDK does. First, fix a reported finding. The recipe adds the zero guard in `app/math_utils.py`, and that finding should come back as resolved. Second, plant a new bug in a file the first run never read. The recipe creates `app/retry.py` with a retry loop that has no limit:

```python
import time
def fetch_with_retry(fetch):
    while True:
        try:
            return fetch()
        except ConnectionError:
            time.sleep(1)
```

Catching this bug proves that the follow-up looked at the repository as it stands now instead of answering from files it already knew.